**Q: I'm new to GitHub Actions and just set up the Claude Code action with the default settings. It fails with some OIDC authentication error. What did I miss?**

A: Most likely a permission. When the Claude Code GitHub Action (anthropics/claude-code-action) uses its default GitHub App authentication, the Claude GitHub app needs an OIDC token in order to function, and the workflow must include the `id-token: write` permission for that. Leaving it out produces OIDC authentication errors.

Add it to the workflow's `permissions` block, for example next to `contents: read`:

```yaml
permissions:
  contents: read
  id-token: write # Required for OIDC authentication
```